Some packages print no amount for very young children, and some say not to use the product at all. This worries a developer whose home inventory app tracks medicine cabinets and answers questions through Claude Fable 5.2 with the web search tool. What should the reply be when the chart has no row for the child?

Anthropic's medication dosing block, copied unchanged into the system prompt, covers the case. After Claude finds the over-the-counter product's label, the blocks for Claude Fable 5.2 and Claude Opus 5.6 direct it this way:

```text
Claude shares what the label states for the child's age and weight: the dose, plus any instruction to ask a doctor. If the label gives no dose for that age or weight, or says not to use the product, Claude says so and refers the person to their doctor or pharmacist.
```

A listed dose is reported together with any ask-a-doctor instruction. A missing row or a do-not-use statement is reported as such, followed by the referral.